# How to run an eval across Claude models and check its LLM judge

These steps apply once an eval has its cases (inputs paired with expected answers) and an LLM judge, meaning a second model that grades free-text answers against a rubric of written rules. The judge's ruling on one answer is its verdict.

1. **Collect the answers.** Nothing can be graded until answers exist. Run your prompt on every case with each model under test, and write every answer to a file.
2. **Pick the judge model.** It is generally best to grade with a model other than the one that wrote the output.
3. **Compare the judge with code, once.** Find cases that an exact check can also grade. Cases whose expected answer is `null`, JSON's empty value, qualify. Send them to both graders and see whether the two agree.
4. **Store verdicts beside answers.** Keeping each verdict next to the answer that it concerns lets you review the judge's work by hand later.
5. **Read the agreement for what it is.** Matching the code grader covers only answers that code could check anyway. The judge's real job is free text, where code can't help, so step 3 doesn't establish reliability there.
6. **Grade a handful yourself.** Take a few saved answers, grade them by hand, and compare your grades with the verdicts. A judge should agree closely with human experts.
7. **Fix disagreements in the rubric.** Wherever your grade and the verdict differ, make the rubric clearer and run the judge again.